**Does `version` in a workflow's agent list work the same way as in the subagent list?**

It does. In the Anthropic Terraform provider, `subagents.enabled.predefined_agents` (agents that the agent can delegate to) and `workflows.enabled.predefined_agents` (agents that a workflow can use) take entries shaped `{ agent = { id = ..., version = ... } }`. Each entry determines which version of its agent runs.

```hcl
multiagent = {
  multiagent_20261001 = {
    workflows = {
      enabled = {
        predefined_agents = [
          { agent = {
            id      = anthropic_beta_agent.researcher.id
            version = anthropic_beta_agent.researcher.version
          } }
        ]
      }
    }
  }
}
```

This entry tracks the researcher, so an apply that changes the researcher also updates the list. Write a literal instead, such as `version = 2`, and the entry stays pinned to that version.